**Two uses for an `mcp_tool_listing` block**

An `mcp_tool_listing` block is the MCP connector's record of the tools that a remote Model Context Protocol server returned, and it can spare the Messages API from asking that server again in either of two ways. One is to return the assistant message that holds the block, unmodified, while sending the same beta header. The other is to copy the block's `tools` into the `tools` field of the server's `mcp_toolset`, the entry that configures that server's tools. Both need a header that supports pinning (beta): `mcp-client-2026-09-15` or `mcp-client-2026-11-21`.